One session is active right now and another is due at the next scheduled time, so stopping a scheduled agent means dealing with both. With Claude Managed Agents (beta) on Claude Models on Google Cloud (Anthropic managed), revoked Google Cloud access touches neither of them. The active session needs a `user.interrupt` event, because sessions already running keep running whatever happens to the deployment. Future runs are handled on the deployment itself. Choose pause to block new scheduled runs while manual runs stay possible, or choose archive to end the schedule for good.